"Marek is away on sabbatical for two months. How do I switch off his Claude access and switch it on again when he is back?" asks an IT administrator at a logistics company on a Claude Enterprise plan.

The answer is to unassign Marek's seat, which someone with the Admin role or above can do:

1. Open Organization settings > Members.
2. Locate Marek in the member list.
3. Click the dropdown under **Tier**.
4. Choose "No seat assigned."

Marek stays a member of the organization during his leave but has no access to Claude. On his return, the administrator follows the same path and chooses "Enterprise seat" in the last step, which gives him access again.